# README Excerpt: The `clients/` Folder of a Three-Language Repository

This repository holds a TypeScript web backend, a C# reporting job and a Go queue consumer. All three call Claude through Claude Platform on AWS, which is Anthropic-operated access to the Claude Developer Platform over AWS infrastructure. Each subfolder creates one client. Set `AWS_REGION` and `ANTHROPIC_AWS_WORKSPACE_ID` before running any of them, since the snippets pass neither value and neither has a default fallback.

## `clients/web` (TypeScript)

AWS support comes in its own npm package, and the class is imported without braces.

```bash
npm install @anthropic-ai/aws-sdk
```

```typescript
import AnthropicAws from "@anthropic-ai/aws-sdk";

const client = new AnthropicAws();
```

## `clients/reports` (C#)

The package is named `Anthropic.Aws`, and the class that it provides ends in `Client`.

```bash
dotnet add package Anthropic.Aws
```

```csharp
var client = new AnthropicAwsClient();
```

## `clients/queue` (Go)

Go fetches the main SDK and imports its `aws` path under the alias `anthropicaws`. The constructor takes two arguments, a context and a `ClientConfig` struct.

```bash
go get github.com/anthropics/anthropic-sdk-go/v2
```

```go
import anthropicaws "github.com/anthropics/anthropic-sdk-go/v2/aws"

anthropicaws.NewClient(ctx, anthropicaws.ClientConfig{})
```

## Adding a fourth language

Contributors are not limited to these three. Python, Java, Ruby, PHP and Rust also have SDK clients for Claude Platform on AWS. Shell scripts can use the `ant` CLI, which needs no client object at all. One `ant` command, `ant beta:worker`, is excluded and does not go to Claude Platform on AWS.